Marta teaches statistics at a college, and her work laptop runs Windows on an account without admin rights. She wants Claude Code, Anthropic's terminal coding tool, to help with grading scripts, but assumes IT has to install it.

She can do it herself. A native Windows install of Claude Code does not need to run as Administrator. It works from either PowerShell or CMD, and the choice changes only which command she types. The prompt tells her where she is: `PS C:\Users\YourName>` means PowerShell, while `C:\Users\YourName>` with no `PS` means CMD.

In PowerShell:

```powershell
irm https://claude.ai/install.ps1 | iex
```

In CMD:

```batch
curl -fsSL https://claude.ai/install.cmd -o install.cmd && install.cmd && del install.cmd
```